Some teams running Google Kubernetes Engine (GKE) would like pods to federate to the Claude API while leaving Kubernetes service accounts unbound from Google service accounts. That is possible, and it changes the issuer: tokens no longer come from `accounts.google.com` but from an OpenID Connect (OIDC) issuer belonging to the cluster, at `https://container.googleapis.com/v1/projects/PROJECT/locations/REGION/clusters/CLUSTER`. Pods use it with a projected `serviceAccountToken` volume. This approach is the Kubernetes Workload Identity Federation (WIF) pattern.